**Q: What's on the wish list for hookify? I'm mainly curious whether JSON rule files are coming.**

JSON is on the list. The README of the hookify plugin in Anthropic's claude-plugins-official repository names five items under "Future Enhancements":

- Severity levels (error/warning/info distinctions)
- Rule templates library
- Interactive pattern builder
- Hook testing utilities
- JSON format support (in addition to markdown)

These are listed as future enhancements rather than as existing features. The format that the README documents for rules is a markdown file with YAML frontmatter, and JSON support is described as an addition to markdown.